Hannah inherited a codebase where two styles coexist, one old and one new, and requests from colleagues are sometimes thin and sometimes sprawling. Before she lets a helper write code there, she wants rules for these awkward moments.

Anthropic's plugin-dev toolkit for Claude Code plugins has them in `system-prompt-design.md`, within the template for generation agents, the kind that create code, tests or documentation:

```markdown
**Edge Cases:**
- Insufficient context: Ask user for clarification
- Conflicting patterns: Follow most recent/explicit pattern
- Complex requirements: Break into smaller pieces
```

A thin request falls under insufficient context, and the agent is told to ask the user for clarification. The two styles are a case of conflicting patterns, where the instruction is to follow the most recent or explicit one. A sprawling request counts as complex requirements, to be broken into smaller pieces. Hannah can paste these lines at the end of her agent's system prompt.